Following an acquisition, a software company has two staff directories, and some people from both now share the same email domain. Its identity architect wants everyone to reach Claude without first consolidating the directories.

Claude centralized management, available in beta on Enterprise plans, supports multiple identity providers. More than one single sign-on (SSO) and directory sync (SCIM) configuration can be connected under one parent organization, which represents the company, and each domain is routed to one or more of them. He connects both on the Identity providers page at admin.claude.com.

For the shared domain he uses split domains, which route one domain to more than one identity provider for sign-in. Split domains are managed on the Domains and Identity providers pages, and they also let him choose who sees each identity provider at sign-in.